Workload Identity Federation is how you obtain the credential for managing MCP tunnels on Claude Platform: an access token with `workspace:manage_tunnels`. An API key doesn't serve for this purpose. Every tunnel is created in a particular workspace, a division of the organization, yet the cap on tunnels isn't set per workspace. The whole organization shares a limit of 10 active tunnels.